**Am I right that Tenable Hexa AI is pitched partly on getting ahead of attackers, and not only on saving analysts some effort?**

Yes. The Claude Marketplace listing for Tenable Hexa AI, the agentic AI engine of the Tenable One Exposure Management Platform, names three uses together. The first is coordinating complex workflows at machine speed. The second is eliminating manual drudgery, which is the effort-saving part you mention. The third is scaling operations before attackers can exploit security gaps. So the listing ties the product's speed and scale to the time available before a gap is exploited, alongside the reduction in manual work. All three are the listing's description of what Hexa AI is for.